Three founders compare notes: one runs a site with many independent sellers, one sells wholesale at negotiated rates, and one takes no payments at all. Each suspects that a commerce assistant assumes an ordinary single-seller shop.

The backend interface in Anthropic's commerce-agents repository covers all three shapes without a different interface. On a marketplace, seller is a search dimension, and the merchant agent acts for the operator that the session names. With account or contract pricing, the price quoted is the session account's, so the wholesaler's customers are quoted their own rates. A business with no checkout of its own has a choice: it can turn the cart off, or it can hand the cart to a quote, a purchase order or a hosted checkout URL.